Reasoning that shows up in the middle of a Claude API response, right after a tool result, is normal when server tools are in use. Apart from that case, Claude's thinking comes at the start of `content`, and the `text` and `tool_use` blocks come later. An application rendering these responses should allow for zero such entries, for one, or for a series of them back to back, and should expect every entry to carry either reasoning or a single progress update. These entries are called thinking blocks.